**Q: Before I approve `UpdateSession` for a service role on Claude Platform on AWS, what can it touch inside a Claude Managed Agents session?**

More than the session record at `POST /v1/sessions/{id}`. This AWS IAM action also authorizes five nested write routes:

```text
POST   /v1/sessions/{id}/events
POST   /v1/sessions/{id}/resources
POST   /v1/sessions/{id}/resources/{id}
DELETE /v1/sessions/{id}/resources/{id}
POST   /v1/sessions/{id}/threads/{id}/archive
```

In practice the role can send events into a session, post to the session's resources, delete one of those resources and archive a thread. Archiving or deleting the whole session stays with `ArchiveSession` and `DeleteSession`. For your audit trail, AWS CloudTrail records each of these calls as a Data event.